A software architect at a logistics company is torn between two plans. One rewrites the routing service in a new language and leaves its design alone. The other changes the language and reworks the design at the same time. He wants to know which plan the Claude Code Migration Kit was built for.

The kit defaults to the first plan, which it calls a structure-preserving migration: same architecture, same data structures, new language. Its README gives the reason, which is that this is the case where the process is mechanical enough to template. The second plan needs care. When a team redesigns as it migrates, parts of the kit change and one part becomes invalid, so the README tells such a team to read "If you're redesigning" first.